**Recipe Cards: One `ant` Command, Five Environments**

Each card adapts the Claude API's `ant` CLI to a different setup with global flags, which are flags available across commands.

**Card 1: The shell exports one key, and this command needs another identity.** Name a profile. With the latest version of `ant`, it takes precedence over `ANTHROPIC_API_KEY` and `ANTHROPIC_AUTH_TOKEN`.

```bash
ant models list --profile staging
```

**Card 2: Another program produces the credential.** Pipe it in, using `--api-key-stdin` for an API key or `--auth-token-stdin` for a bearer token. Both read standard input to the end, which leaves no room for a piped request body, so the body goes in flags.

```bash
printf '%s' "$KEY" | ant beta:agents create --api-key-stdin \
  --name "My Agent" --model '{id: claude-opus-5-6}'
```

**Card 3: The API key is scoped to the organization.** Give a workspace ID, which `ant` sends as the `anthropic-workspace-id` header. Setting `ANTHROPIC_WORKSPACE_ID` has the same effect.

```bash
ant models list --workspace-id wrkspc_...
```

Admin API commands are the exception to remember. They define a `--workspace-id` of their own, and there it names the workspace that the command manages.

**Card 4: Requests must go to a different address.** `--base-url` replaces the API base URL.

**Card 5: The target is Claude Models on Google Cloud (Anthropic managed).** Leave out `--workspace-id` and `--base-url`. Four dedicated flags do that job instead: `--google-cloud-project`, `--google-cloud-workspace-id`, `--google-cloud-location` and `--google-cloud-base-url`.